On Claude Enterprise, the Compliance API reaches four kinds of data in addition to the Activity Feed of organization events:

- The directory of users, roles, and groups across every linked organization.
- The effective settings in force for each organization.
- The chats, files, and projects held in claude.ai organizations.
- Sessions in Cowork, Claude Code, Claude Science, Claude for Microsoft 365, the Claude add-ins for Google Docs, Google Sheets, and Google Slides, Claude in Chrome, Claude Tag, and the new projects experience.

This wider coverage applies to Claude Enterprise organizations.